**Q: `ToolAnnotations` gives `true` as the default for `destructiveHint`, so I can skip setting it on my `always_ask` tools, right?**

No, set it yourself. For calls to an in-process MCP tool with `permission_policy: "always_ask"`, Claude Code treats an unset `destructiveHint` as `false`, despite the `true` default listed under `ToolAnnotations` in the TypeScript Agent SDK. This matters in `auto` and `plan` mode, where the auto mode classifier can allow some `always_ask` calls before they reach your `canUseTool` callback. Pass the hint explicitly as the last argument to `tool()`:

```typescript
{ annotations: { destructiveHint: true } }
```

The `always_ask` policy works with Agent SDK v0.3.301 or later and Claude Code v2.1.301 or later.